A game studio's developer localizes character dialogue from English into Spanish with Claude, and wants the lines to sound like everyday talk between friends. Her prompt currently gives the lines and a one-word hint, "localize."

Two prompt changes apply. Claude can detect the target language automatically, but spelling out both the input language and the output language improves reliability. For greater fluency, the prompt can ask for "idiomatic speech as if it were a native speaker." Both fit in the system prompt, shown with the Python SDK and Claude Opus 5.6:

```python
client = anthropic.Anthropic()

message = client.messages.create(
    model="claude-opus-5-6",
    max_tokens=1024,
    system="Translate the user's message from English to Spanish. Use idiomatic speech as if it were a native speaker.",
    messages=[{"role": "user", "content": "No way, you beat the boss already?"}],
)
```